**A pause before the voice assistant speaks**

A developer is building a hands-free cooking assistant that reads Claude's replies aloud as they stream in. Her code throws away the reasoning text that arrives first, since cooks only want the answer, but it still has to wait for that text to pass.

The Claude API's thinking feature has a setting for this. Thinking is the work that Claude does before it answers, and `display` controls what you see of it. With `display` set to `"omitted"`, the API sends no thinking text ahead of a streamed answer, so the answer can start sooner.

She can use `"omitted"` in place of discarding the text in her own code. The gain is in streaming speed only. The response costs no less, because the full thinking is billed with any `display` value.